**Mid-conversation tool changes: control rather than discovery**

Mid-conversation tool changes, a Claude API beta, let an application add or remove tools between turns with `tool_addition` and `tool_removal` blocks while the cached prompt prefix survives. The application decides that the tool set differs and says so explicitly. The tool search tool answers another need: Claude looks through a large library and finds relevant tools itself. The choice turns on who makes the decision. The beta header for tool changes is `inline-tools-2026-09-15` or `mid-conversation-tool-changes-2026-07-01`, and Claude Sonnet 5 is not supported.